Data and External are the two pink layers in the light-theme palette of the code-map template in Anthropic's Playground plugin, a template for interactive HTML diagrams of codebase architecture. Data covers database, cache and storage, and its nodes are filled with #fce7f3 (pink-100). External covers third-party services and APIs, and its node fill is the darker #fbcfe8 (pink-200).